**I think `imchat:bot` is the scope for running a chatbot in Zoom's chat client, including editing what the bot already posted. Have I got that right?**

Yes. `imchat:bot` is one of Zoom's classic OAuth scopes, and its description reads "Enable Chatbot within Zoom Team Chat Client". The Zoom plugin for Claude, in its `classic-scopes.md` reference, lists four associated APIs:

- Send Chatbot messages
- Edit a Chatbot message
- Delete a Chatbot message
- Link Unfurls

Editing is covered by Edit a Chatbot message, and the same scope lets the app send and delete Chatbot messages. Link Unfurls is also grouped under this scope.